**Fetching a chat file from the command line**

To pull a chat file's binary content in a terminal, two values are needed: the file's tagged ID and a Compliance API key. With them stored in `CLAUDE_FILE_ID` and `ANTHROPIC_COMPLIANCE_API_KEY`, this request does the download:

```bash
curl https://api.anthropic.com/v1/compliance/apps/chats/files/$CLAUDE_FILE_ID/content \
    -H 'anthropic-version: 2026-10-21' \
    -H "Authorization: Bearer $ANTHROPIC_COMPLIANCE_API_KEY"
```

The key travels in the `Authorization` header after the word `Bearer`. This command targets the Claude Compliance API endpoint `GET /v1/compliance/apps/chats/files/{claude_file_id}/content`, known as "Download file content".